A managed-services technician supports three clients who keep skill files for the Claude Office add-in on three different clouds. He needs the commands that let the add-in's browser read those files.

Anthropic's claude-for-msft-365-install bootstrap guide says to set bucket CORS once, allowing GET from `https://pivot.claude.ai`, because presigned URLs don't grant CORS.

On S3, run `aws s3api put-bucket-cors --bucket <name> --cors-configuration file://cors.json` with this file:

```json
{ "CORSRules": [{ "AllowedOrigins": ["https://pivot.claude.ai"], "AllowedMethods": ["GET"], "AllowedHeaders": ["*"] }] }
```

On GCS, run `gsutil cors set cors.json gs://<bucket>` with this file:

```json
[{"origin": ["https://pivot.claude.ai"], "method": ["GET"], "responseHeader": ["*"]}]
```

On Azure, one command does it:

```bash
az storage cors add --services b --methods GET --origins https://pivot.claude.ai --allowed-headers '*' --account-name <name>
```

With the rule in place, the browser stops blocking the add-in's `skills[].url` fetches for lack of CORS.